**Global config keys in Claude Code**

Global config keys are a short group of Claude Code keys, `autoConnectIde` among them, that belong in `~/.claude.json` and not in a settings file. Claude Code ignores them in every other location, including `settings.json`. Most of these keys are written for you by Claude Code and by the `/config` command, and editing them by hand is also supported. A hand-edited `~/.claude.json` entry looks like this:

```json
{
  "autoConnectIde": true
}
```